# How to delete a Claude chat with curl and the compliance Delete chat endpoint

These steps use the Claude API's Delete chat endpoint. The deletion is permanent and cannot be undone, so check the chat ID before sending anything.

**1. Set the chat ID.** The endpoint's only path parameter is `claude_chat_id`, a string containing the chat's tagged ID, such as `claude_chat_abc123`. Store it in the shell variable `CLAUDE_CHAT_ID`.

**2. Set the key.** Put your compliance API key in `ANTHROPIC_COMPLIANCE_API_KEY`. The command below sends it as a Bearer token in the `Authorization` header.

**3. Send the request.**

```bash
curl https://api.anthropic.com/v1/compliance/apps/chats/$CLAUDE_CHAT_ID \
    -X DELETE \
    -H 'anthropic-version: 2026-10-21' \
    -H "Authorization: Bearer $ANTHROPIC_COMPLIANCE_API_KEY"
```

The endpoint lists two headers. `anthropic-version` is a string and is not marked optional, which is why the command includes it, here with the value `2026-10-21`. `x-api-key` is an optional string, and this command leaves it out.

**4. Read the result.** For the chat `claude_chat_abc123`, a successful call comes back with status 200 and this body:

```json
{
  "claude_chat_id": "claude_chat_abc123",
  "id": "claude_chat_abc123",
  "type": "claude_chat_deleted"
}
```

The value `claude_chat_deleted` confirms that the deletion took place, and the ID in the body matches the one that you placed in the URL path in step 1.